**We run three agents with context editing, on Claude Opus 4.8, Claude Sonnet 5 and Claude Sonnet 5.6. All are headed to Claude Opus 5.6. Same checks for each?**

Not quite. For the agents on Claude Opus 4.8 and Claude Sonnet 5, confirm that each one saves its tool results. The Claude Opus 5.6 migration checklist for Messages API code lists that check for agents that use context editing and start from Claude Opus 5.5, 5, 4.8, 4.7, 4.6, 4.5 or 4.1, or from Claude Sonnet 5.5 or 5.

Your third agent is the exception. Of all the starting models that the checklist covers, Claude Sonnet 5.6 is the only one for which the item doesn't appear.